**Questions and answers about Jedify's claims**

*What does the Jedify plugin for Claude say it provides?*
Its Claude marketplace listing describes a governed context layer, for users and their AI agents, over an organization's data and knowledge. The layer takes the form of a living Context Graph, which is Jedify's term for the structure that links source systems, terminology, business rules, entities and metrics.

*Does a user have to know which system holds the data?*
The listing says no. It states that agents drawing on the Context Graph can reason, answer and act with the right business meaning "without users needing to know where the underlying data lives."

*What happens when the data or the business logic changes?*
Jedify claims that its context remains synchronized through both kinds of change. The listing presents this as helping agents deliver "more accurate, consistent, and trustworthy results," and it names two settings for that benefit: analytical workflows and agentic workflows.

*How many tools come with the plugin, and what are they called?*
Sixteen are listed. In alphabetical order they are `ask_a_research_question`, `ask_a_single_question`, `ask_an_agent`, `ask_questions`, `check_question_status`, `contextualize`, `create_share_link`, `data_collection_strategy`, `get_questions_data`, `get_semantic_layer_entities`, `list_agents`, `logout`, `run_sql_query`, `search_semantic_layer`, `stop_question` and `wait_for_completion`.

*Whose statements are these?*
The descriptions of the Context Graph, of synchronization and of improved results all come from Jedify's listing in the Claude marketplace.